To call a pre-4.6-generation Claude model on Amazon Bedrock's `bedrock-runtime` endpoint, start with the model's dated Bedrock ID and place an inference profile prefix on it. `us.` and `global.` are examples of such prefixes. For Claude Haiku 4.5, the ID that receives the prefix is `anthropic.claude-haiku-4-5-20251001-v1:0`. It shows the dated format that `bedrock-runtime` uses for models older than the Claude 4.6 generation:

```text
anthropic.claude-{name}-{major}-{minor}-{YYYYMMDD}-v1:0
```